**Four misconceptions about tunnel hostnames in Claude Enterprise OAuth sign-in**

A tunnel hostname is the address at which Claude reaches an internal server through an MCP tunnel. These beliefs about it cause mistakes when an MCP server's OAuth authorization server is involved.

**"Once the tunnel runs, Claude discovers working OAuth URLs by itself."** By default, Claude takes the URLs from two documents: the authorization server's metadata and the MCP server's `/.well-known/oauth-protected-resource`. A private authorization server usually lists internal hostnames there, and sign-in fails. A public one fails too if its source-IP allowlist blocks Anthropic's outbound IP addresses. The fix is one of two methods, Tunnel OAuth configuration or split metadata, and you complete only the one you pick.

**"Every OAuth endpoint should move to the tunnel hostname."** The authorization endpoint can't. The member's browser calls it, and a tunnel hostname accepts connections from Claude alone. That endpoint stays public or on a corporate network that the device is on. The metadata, the token endpoint and any dynamic client registration endpoint are called by Claude, so each can be public or on a tunnel hostname.

**"The hostname keeps the internal port, and it needs a connector."** Neither holds. Given a route to `https://sso.example.corp:8443` named `auth`, the hostname joins that name to the tunnel domain shown on the tunnel's page in claude.ai: `https://auth.abc123.tunnel.anthropic.com`, with no port. Both methods need this route, and the route has no connector of its own.

**"A new hostname always means a new certificate."** It depends on the server certificate that the tunnel's proxy has. A wildcard certificate, such as the one that the setup component provides, already covers the added hostname. Any other kind has to be renewed with one that includes it.